A production supervisor suspects that jobs on one machine run longer than planned, and he wants to know where an assistant would find planned and actual times along with scrap. If his plant runs Infor M3, the Claude for Manufacturing plugin reads production work orders with `PMS100MI_SearchMO` and `PMS100MI_Get`, the counterpart of NetSuite's `workorder`. Operation standards and actuals come from `PMS100MI_LstOperations`, whose fields include `WorkCenter`, `SetupTime`, `RunTime`, `UsedLaborSetupTime`, `UsedLaborRunTime` and `ScrappedQuantity`. Materials on a work order come from `PMS100MI_LstMaterials`, as component items and quantities. One caution applies: M3 sets the time unit per work center, so until the plant's profile records it under `### ERP scope`, operation times are reported with the unit unconfirmed and are not costed.